Zero rows came back. A developer at an architecture-rendering firm had queried Claude Platform for records of Anthropic personnel viewing company data, and he is about to tell his manager that nothing anywhere was seen, including the data kept in the firm's own storage bucket.

The result supports a narrower statement. When the Compliance API Activity Feed holds no `anthropic_access` events, it shows no access by Anthropic personnel for everything that Access Transparency covers. Recent access might still be missing, since an event can arrive up to 2 business days late.

The bucket is a separate matter. On Claude Platform there is currently no Access Transparency record for data in customer-owned storage, so an empty feed says nothing about it. For an Amazon S3 bucket, he can look at what AWS CloudTrail in the firm's AWS account records about Anthropic's calls.